Each repair record exported for Anthropic's Claude for Manufacturing plugin must carry the maintenance system's unchanged ID as `work_order_id`, plus an `asset_id` identical to the one in the MES (manufacturing execution system) downtime export, with both columns where IDs differ. It also needs `asset_name`, `opened_at`, a `status` of `open`, `in_progress` or `closed`, and a never-blank `type` mapped to `corrective`, `preventive` or `inspection`. Five fields may be omitted: `failure_mode`, `pm_plan_id`, decimal `labor_hours`, `parts_used` as `part_no:qty;…`, and `close_out_note`, verbatim text that `breakdown-diagnosis` mines. These rules come from the plugin's maintenance export spec.